No choice of Claude model moves this feature out of beta, and neither zero data retention nor HIPAA eligibility extends to it. A `/v1/messages` call falls under these data handling terms when it includes `mcp_servers`, the field that lists remote Model Context Protocol (MCP) servers, and standard policy then determines how its data is retained. The beta label applies to the Messages API and to Managed Agents alike. The feature is the MCP connector.